**Q: Our clinic's state has no plausibility file in the legal-clinic plugin. Won't `/deadlines` just borrow the California ranges, since those are filled in?**

A: No, the skill forbids that: "Do not fall back to the CA table for a non-CA clinic." In Anthropic's claude-for-legal legal-clinic plugin, the `deadlines` skill sanity-checks due dates against typical ranges kept in `references/plausibility-bands/{state}.md`. If that file doesn't exist for the clinic's jurisdiction, the skill makes a hard stop at cold-start instead of silently running without checks. It tells the supervisor that it can still track deadlines but cannot sanity-check them. If the supervisor acknowledges the gap and proceeds, every entry is written with this warning:

```yaml
warnings: no-plausibility-band
```

The supervisor's review should then treat those dates as unchecked.